An ID such as `elst_011CZkZEw1jJdr7oATSiWoB2` identifies one whole CSV file that Anthropic has published for companies that serve Claude to their own customers and want to offer them zero data retention (ZDR) on certain models. New files arrive as new versions, each carrying a separate `elst_` ID. A company holding one must treat it as confidential under its Agreement with Anthropic: the contents serve eligibility checks and nothing else, and only the colleagues who need the file for those checks should see it. This versioned file is Anthropic's ZDR eligibility list.